# Worked example: two rejected messages, one finding

This hypothetical case follows the rules of the early reachability audit, stage 2 of the attack-surface-analysis skill in the Claude Security plugin for Claude Code. A server accepts two message types, A and B. The protocol permits both only after the session is established, and the server rejects both when they arrive sooner.

**Compare the orderings.** Step 4 sets the earliest state at which the implementation processes each message type against the earliest state the required ordering allows, and every gap is a finding. The question is whether either message is processed early, not whether it is finally accepted.

**Message A.** The dispatcher refuses it before touching its body. The audit separates processing from rejection, so A is correctly gated. No handler or parser code executes early, and there is no finding.

**Message B.** The server decompresses the body and only then consults the state guard. This is the shape called "parse before state check": a guard exists, but parsing, decompression, or verification runs ahead of it. Everything the parser touches is early-reachable despite the eventual rejection.

**Name the fix.** The gap in B is a finding, as are unintended-early items and boundary bookkeeping defects. The skill tells Claude to name the smallest change that would fix it, here "check state before parsing". The other directions it lists are adding the state guard, gating the dispatch, and recording the crossing. Designing and applying the change is out of scope.

**Validate.** In step 7 the finding goes to a clean agent, a validator that is given the claim and its coordinates but never the auditor's trace or notes. B enters the report and the counts only if it is confirmed. A refuted or unresolved result is recorded separately.